**Can mods load here at all?**

Before installing a Claude Code mod or opening a session, you can learn whether mods are allowed to load. Change to a directory without a mod in it and run this in your shell:

```bash
claude plugin test
```

The reassuring result is a message containing `no hooks module to load`. Even with that result, a mod you install can still be refused if your organization has set `allowManagedModsOnly` to allow only its own mods, because the command says nothing about that setting.